Code Review for Claude Code, which analyzes GitHub pull requests and comments on the lines where it finds issues, is not available to add to a custom role on Enterprise plans at this time. It isn't offered as a capability when a custom role is created. Owners and Primary Owners enable Code Review once for the organization and select which repositories to include.